The `/vendor-ai-review` skill (ai-governance-legal plugin, anthropics/claude-for-legal) places a gate before Claude recommends signing the version of a vendor AI agreement that the company will execute. Claude first reads `## Who's using this` in `~/.claude/plugins/config/claude-for-legal/ai-governance-legal/CLAUDE.md`. If the Role there is Non-lawyer, Claude notes that signing has legal consequences, asks whether the user has reviewed the agreement with an attorney, and does not go past the gate without an explicit yes. Review and redline drafts for attorney consideration are exempt; only signature triggers the gate.